A museum's audio-guide team deploys its visitor chat on Microsoft Foundry hosted on Azure. A prototype built on Claude Opus 5.6 with the Claude API summarized the start of each tour and kept Claude's latest reasoning intact. They want the same in production.

The prototype used compaction with preserved thinking, in which an API-written summary replaces older messages and thinking blocks in later turns can remain valid. Microsoft Foundry (hosted on Azure) offers it in beta through the Messages API on four models: Claude Opus 5.5, Claude Sonnet 5.6, Claude Sonnet 5.5, and Claude Haiku 5.5. Claude Opus 5.6 is not listed there, and neither is any Claude Fable or Claude Mythos model.

The team can switch to one of the four, or use Foundry hosted on Anthropic, which lists Claude Opus 5.6. The beta header `compact-2026-09-04` is required either way.